If `claude --plugin-dir ./my-plugin` exits with code `1` before a session opens and says the flag is disabled by your organization's managed settings, an administrator has blocked it. The same block covers `--plugin-url`, the other Claude Code flag that loads a plugin for one session, along with any folders listed in the `CLAUDE_CODE_PLUGIN_DIRS` variable. The managed setting responsible is `disableSideloadFlags`.